A site reliability engineer wants data from the company's Claude Desktop installs to land in the monitoring stack that his team already runs. His test collector listens on an unencrypted address, `http://otel.example.com`, and he plans to paste that address into the settings.

The company uses the Enterprise Admin Console, where administrators save the configuration that Anthropic delivers to users' apps. The place for this setting is the console's **Telemetry & updates** page, which lets an administrator configure an OpenTelemetry collector. A collector configured there must use an `https://` endpoint, so his `http://` address doesn't meet the requirement. He needs to serve the collector over HTTPS and enter an address such as `https://otel.example.com`. The OpenTelemetry export goes to his collector only, and Anthropic doesn't store it.